**Q: The linter and the type checker are both complaining about my patch to anthropic-sdk-typescript. Can I just suppress the warnings and move on?**

Only rarely. The `CLAUDE.md` contributor guide in anthropics/anthropic-sdk-typescript says a suppression usually means the code is doing something wrong, so the first step is to fix the code or its types. If a suppression does stay, it has to name the rule it silences and have an obvious reason.

The guide takes the same line on types, saying "Type safety comes first." It accepts that going around the type system is occasionally necessary, but treats doing so as usually a sign that something should be restructured.